Anthropic's guide "Claude for the legal industry" describes legal work as running on a broad stack. The parts it lists are contract lifecycle systems, research platforms, document management, e-discovery and data rooms, plus the firm-specific precedents and house style that sit on top. The guide says that Claude connects to all of it.